**Why helper programs go in administrator-only folders**

Claude Desktop on 3P launches the program that supplies a managed MCP server's request headers under the operating-system account of each user. For that reason the program belongs, on every device, in a folder that nobody but administrators can change. On Windows that means a location under `C:\Program Files`, spelled out in full from the drive letter, as in `C:\Program Files\Corp\corp-sso-token.exe`. A variable such as `%ProgramFiles%` should not appear in the path. The rule covers the executable set in `headersHelper` and every script named in `headersHelperArgs`.